On Team and Enterprise plans, when you share a Claude Science chat, people in your organization can open its figures, tables, protein structures and other results in interactive viewers, which require **Artifacts** to be on. No plugin setup is needed from them, on one condition: your organization must make available to them the **Claude Science** plugin, even though they don't add it.